An agent in Claude Managed Agents edits its persistent notes by writing files in a directory, which is a memory store mounted into the session's container. Those writes appear in the audit history just as API updates do. Each agent-side write to the mount creates an immutable snapshot known as a memory version, whose `operation` is `"modified"`. Memory stores are in public beta. The Python SDK can filter the history to that value, which also includes host-side updates:

```python
for v in client.beta.memory_stores.memory_versions.list(store.id, operation="modified"):
    print(v.id)
```